**Q: I've been assuming that skills in a Claude Code plugin are only for things the model picks up by itself, and that slash commands have to be written some other way. Have I got that right?**

No, skills handle both. The README of the example-plugin in Anthropic's `claude-plugins-official` repository names skills as the preferred format for model-invoked capabilities and also for slash commands that a user invokes. Either kind goes in the plugin's `skills/` directory, where you create a subdirectory for the skill and put a `SKILL.md` file inside it. The example-plugin shows one of each: `skills/example-skill/SKILL.md` is the model-invoked one, and `skills/example-command/SKILL.md` is the slash command.